**Q: Yesterday the release note came before the deploy report. Today it came after, and it's phrased differently. I didn't touch the code. Did something break in my Claude Managed Agents async tools setup?**

That variation is expected. The Python tutorial program prints whatever the release agent, running on `claude-opus-5-6`, sends in its `agent.message` events, and both the wording and the order of those messages change between runs. Identical code can therefore give you the draft first on one day and the deploy outcome first on the next.

So don't judge a run by comparing its text with an earlier one. To confirm that the turn finished, check the closing line, where `Session idle: end_turn` marks the end of the turn. Async tools are part of the Managed Agents beta, which uses the header `managed-agents-2026-04-01`.